A bike-share operator's rebalancing agent looks up dock counts, checks van locations, then picks a move. To carry the plan between lookups, the developer makes Claude write a scratch note that his code pastes into each new prompt.

Adaptive thinking on Claude Platform replaces the note. With it, Claude decides how much reasoning a request needs, and it combines with one tool call or several. The agent reasons between calls and keeps its reasoning from turn to turn, provided the thinking blocks in each Messages API response go back correctly.

With the Python SDK and Claude Opus 5.6 (`claude-opus-5-6`), he passes `thinking={"type": "adaptive"}` and appends each full `response` to his `messages` list before the tool results:

```python
messages.append({"role": "assistant", "content": response.content})
```

The blocks are required when returning tool results and must be unchanged, even empty ones. A forced tool call skips thinking or returns an error.